**I've trained neural nets for years but never embedders. What does Voyage AI say it tunes for quality, and is the tech related to generative models like Claude?**

There is a resemblance: like generative models, embedding models rely on powerful neural networks to capture and compress semantic context. Their output is a numerical representation of text that lets you measure semantic similarity.

Voyage AI's researchers optimize every component of the embedding process. The components named include model architecture, data collection, loss functions and optimizer selection, and the Voyage AI blog covers the technical approach in more depth. Voyage AI by MongoDB is one provider you can pair with Claude, since Anthropic doesn't offer its own embedding model. It's still advisable to assess a variety of embeddings vendors for your use case.